**Reference sheet: availability of Claude's thinking feature**

Thinking lets Claude reason through a problem ahead of its answer. The feature's status is stable. It is eligible for zero data retention (ZDR), although restrictions apply to Covered Models.

*Platforms.* Thinking is stable on each of these:

- Claude API
- Amazon Bedrock
- Amazon Bedrock (bedrock-runtime)
- Claude Platform on AWS
- Claude Models on Google Cloud (Anthropic managed)
- Claude Models on Google Cloud (Google managed)
- Microsoft Foundry

*Models.* Twenty model IDs support thinking, grouped here by family:

| Family | Model IDs |
|---|---|
| Fable | `claude-fable-5-2`, `claude-fable-5-1`, `claude-fable-5` |
| Mythos | `claude-mythos-5-2`, `claude-mythos-5-1`, `claude-mythos-5`, `claude-mythos-preview` |
| Opus | `claude-opus-5-6`, `claude-opus-5-5`, `claude-opus-5`, `claude-opus-4-8`, `claude-opus-4-7`, `claude-opus-4-6`, `claude-opus-4-5-20251101` |
| Sonnet | `claude-sonnet-5-6`, `claude-sonnet-5-5`, `claude-sonnet-5`, `claude-sonnet-4-6` |
| Haiku | `claude-haiku-5-5`, `claude-haiku-4-5-20251001` |

Two of the IDs end in a date: `claude-opus-4-5-20251101` and `claude-haiku-4-5-20251001`.

*Support does not mean thinking on every call.* A listed model can still answer without thinking, because adaptive thinking has Claude determine per request whether to reason first. Effort, the setting for how many tokens go into a whole response, affects how often thinking happens. With Claude Fable 5.2 (`claude-fable-5-2`), nearly every reply is preceded by thinking at `high` effort and at any higher level.